**Hiding a query parameter's value from the check**

If a tool passes a key in a URL's query string, Anthropic's request check can be shown `redacted-by-agent-proxy` in its place while the destination host and your request hook (the executable that can block or answer requests) receive the value unchanged. Claude Code's self-hosted Agent Proxy does this, as a best effort, for parameters listed in `SELF_HOSTED_AGENT_PROXY_REDACT_QUERY_KEYS`. Request paths aren't covered, and neither is GitHub traffic relayed by the proxy. When the request goes to a host of Anthropic's own, the unmasked value arrives at Anthropic or at the provider serving the site.